A fund accountant named Yuki is preparing for a review. She needs to see money called from investors, money paid out, each investor's account and the fund's statements, and she wants to know which of these a prompt can reach.

All four have tools in the AngelList plugin for Claude, which is built on AngelList MCP. Each comes in a get form with a singular name and a list form with a plural name:

- Capital accounts: `get_capital_account` and `list_capital_accounts`
- Capital calls: `get_capital_call` and `list_capital_calls`
- Distributions: `get_distribution` and `list_distributions`
- Financial statements: `get_financial_statement` and `list_financial_statements`

That makes eight tools for Yuki's four topics. Once she has added the plugin from the Claude marketplace and authenticated, she can put her review questions as prompts.